"Verification transfers; capability does not" is a rule about multi-model setups in an eval-driven cost-reduction search for a Claude-powered app. Checking carries over from one model to another, whereas the ability to do the task does not. The rule explains why tasks with a visible, checkable artifact are singled out: they form one of the few task shapes for which a team of models may be worth a preflight, when one strong model at the right effort is otherwise the usual answer.